Promotion forms at an esports league include a checkbox for moving a staffer onto team-based Claude permissions. The form knows only an email address, and the developer has to turn that into a role change.

With the Claude Enterprise (claude.ai) Admin API this takes a read and a write. `GET /v1/organizations/users` lists members or looks one up by email address, and `GET /v1/organizations/users/{user_id}` reads one member once the ID is known. Both need `read:members`. The role is then changed with `POST /v1/organizations/users/{user_id}`, which needs `write:members`.

Only two roles can be assigned this way: `user`, a standard member, and `managed`, a member whose permissions come from the custom roles attached to their groups. Assigning `managed` also requires `write:rbac_groups`. People holding `owner`, `membership_admin` or `primary_owner` cannot be modified through the API.